Prices and product details change, and a sales enablement lead worries that drafting agents will keep quoting last month's information. Shahboz Ibragimov, a business development representative at Anthropic in Japan, explained on October 16, 2026 how updates reach his Nakama fleet on Claude Managed Agents. Claude posts a morning brief of product and pricing updates. The Nakama coordinator, the agent that acts as the fleet's operations manager, picks up that brief and writes the necessary changes into the shared knowledge base. That knowledge base is a memory store that every agent reads and writes, and it is where the drafting agents Sabaki, Henji and Nokori draw the contents of their emails.